A developer who wants several exchanges to share one context, stay in one session, and run over a connection under the program's own control should use `ClaudeSDKClient` from Claude's Python Agent SDK. The opposite profile also exists: one exchange, a fresh session by default, and no connection handling to write because it is managed automatically. That profile describes the SDK's `query()` function.